**Q: How many steps in the earnings-analysis workflow, and how does it start?**

The `earnings-analysis` skill in Anthropic's `anthropics/financial-services` repository organizes an earnings update, its report on a covered company's quarterly results, into 5 phases. Phase 1 is Data Collection, which is allotted 30-60 minutes. The skill's main file, `SKILL.md`, gives only the high-level workflow for that phase, including the date checks to complete before starting. The detailed search procedures and verification steps are kept in a separate file, `references/workflow.md`.